A furniture retailer's engineers want to pilot Claude Fable 5.2 for writing product descriptions. Most of their systems live on Microsoft's cloud, and they wonder whether they must switch providers or fill out an application before a first test.

They can stay where they are, because Microsoft Foundry serves Claude Fable 5.2. The full set of platforms is:

- the Claude API
- Amazon Bedrock (`bedrock-runtime`)
- Claude Platform on AWS
- Claude Models on Google Cloud (Anthropic managed)
- Claude Models on Google Cloud (Google managed)
- Microsoft Foundry

For a quick prototype directly on the Claude API, Claude Fable 5.2 needs no access approval. The model ID is the same everywhere except Amazon Bedrock, which takes an inference profile ID such as `global.anthropic.claude-fable-5-2`:

```python
model = "claude-fable-5-2"
```